Fallback credit's model list is identical across the Claude API, Microsoft Foundry (hosted on Anthropic), Claude Models on Google Cloud (Anthropic managed) and Claude Models on Google Cloud (Google managed). The feature is a Messages API beta that lowers the cost of retrying a refused request on another model. By family, the list is:

- Opus: Claude Opus 5.6, Claude Opus 5.5, Claude Opus 5
- Sonnet: Claude Sonnet 5.6, Claude Sonnet 5.5
- Fable: Claude Fable 5.2, Claude Fable 5.1, Claude Fable 5
- Mythos: Claude Mythos 5.2, Claude Mythos 5.1